**Finding, reading and creating Datadog notebooks**

To browse Datadog notebooks by author, search text, template status or type, pass `author_handle`, `query`, `is_template` or `type` (plus `count` and `start`) to `GET /api/v1/notebooks`. Every cell of one notebook is available from `GET /api/v1/notebooks/{id}`. A new notebook needs a `data` object of type `notebooks` whose attributes are a `name`, a `cells` array and a `time` value such as:

```json
{"live_span":"1h"}
```

The datadog-api skill in Anthropic's claude-tag-plugins repository sends that body to `POST /api/v1/notebooks`.